**How Claude divides a post-earnings model update across three products**

When a company reports earnings, an analyst has to gather the new numbers, test a financial model against them, edit the model and prepare a slide for a meeting. Anthropic's workflow for this job gives each stage to a different product. Claude Cowork gathers the earnings data and cross-references it against the model. Claude for Excel is where cells get edited, with the workbook open. Claude for PowerPoint is where the slide is built.

The Cowork stage draws on two inputs. One is the S&P Global connector, which must be enabled and through which Claude pulls the company's earnings release and the transcript of the earnings call. The other is a folder that the analyst attaches, from which Claude reads the financial model. With both in hand, Claude reports where the analyst's forecast missed the reported figures and which assumptions in the model the transcript does not back up.

Responsibility is divided as well. Claude does the data pull and the cross-referencing, and the analyst decides what moves in the model. Claude's findings arrive as flags, meaning cells or assumptions marked for review, and the analyst reads them before anything changes.

At the last stage, the conversation carries from Claude for Excel into Claude for PowerPoint. By the time the analyst opens the deck, Claude already knows which cells were changed in Excel. The earnings results and the investment thesis need no second explanation, and a request as short as "build me the page" is enough.